A grant writer's nonprofit has moved staff onto a third-party (3P) deployment of Claude Desktop, and he wants to bring along his earlier conversations from claude.ai. A colleague's handwritten instructions tell him to download his data export as a zip, find the file on his computer, and load it into the app by hand.

He can skip the download. Claude Desktop v1.32885.1, dated 2026-08-18, added an option for 3P deployments to sign in to claude.ai directly from the import wizard. The wizard then fetches the data export, with no manual zip download needed. On that version or later, he opens the import wizard, picks the option to sign in to claude.ai, and signs in with the account that holds his history. History import is available to users when the organization has set `claudeAiImport.enabled` to `true`.